A developer wants a data-migration agent to summarize its own history automatically once it grows large. She configured the summarizing option and assumed that the SDK would handle any beta opt-in for her.

Her agent uses the tool runner, the beta SDK helper that manages Claude's tool-use loop, and the feature is compaction at a token threshold. Enabling it takes two separate steps. The first is an entry of type `compact_20260112` in the `edits` array of the runner's `context_management` request parameter:

```json
{
  "context_management": {
    "edits": [{ "type": "compact_20260112" }]
  }
}
```

The second step is the one she skipped. The runner has to be created with the `compact-2026-01-12` beta, and the developer must supply it, since the runner does not add it. With both in place, the API summarizes the conversation at the threshold and the runner returns that summary on subsequent requests.